**`"strict": True` for validated tool inputs (Python SDK)**

`"strict": True` on a Claude API tool definition suits cases where parameters must exactly match the schema. Here `destination` is a string, `departure_date` is a date-formatted string, and `passengers` is limited to the integers 1 through 10. Only the first two are required, and no other properties are allowed. The match is guaranteed when the stop reason is `tool_use`.

```python
client = anthropic.Anthropic()
response = client.messages.create(
    model="claude-opus-5-6",
    max_tokens=1024,
    messages=[
        {
            "role": "user",
            "content": "Search for flights to Tokyo departing June 1, 2026",
        }
    ],
    tools=[
        {
            "name": "search_flights",
            "strict": True,
            "input_schema": {
                "type": "object",
                "properties": {
                    "destination": {"type": "string"},
                    "departure_date": {"type": "string", "format": "date"},
                    "passengers": {
                        "type": "integer",
                        "enum": [1, 2, 3, 4, 5, 6, 7, 8, 9, 10],
                    },
                },
                "required": ["destination", "departure_date"],
                "additionalProperties": False,
            },
        }
    ],
)
print(response)
```